A seventh-grade science teacher has watched his class spend ten minutes trying to coax a classroom chatbot off topic. He asks himself whether the people who build these tools expect children to behave this way.

At MagicSchool, a K-12 AI platform, they do. Chris Rohlfs, the company's Staff Data Scientist for AI Trust, Safety, and Quality, named this behavior as a challenge of K-12 moderation when Anthropic asked him about the core difficulty. He said that "K-12 students naturally explore and push boundaries." His conclusion was that the AI MagicSchool provides to classrooms needs to be robust and has to adhere to strict guidelines that the company sets. Those guidelines cover three areas: safety, fairness and educational value. By Rohlfs's account, the teacher's students are doing something natural, and the requirement falls on the AI.